**What does `model_not_budgetable` mean? I got it when changing the spend limit on a Managed Agents session, and the amount seemed fine.**

That reason concerns models, not the amount. When you set `budget`, the session's enforced spend ceiling, through the Claude API's beta Update Session endpoint (`POST /v1/sessions/{session_id}`), each model that the session is able to run needs a public list price. If even one lacks it, the request is rejected with reason `model_not_budgetable`.

The check covers all models the session can run, so look at the whole set. It's separate from two other budget rejections: `budget_create_only`, for a session created without a budget, and `budget_not_raised`, for lowering `max_list_cost` to or below the consumed list cost.